**How do I put a service account into a workspace from Rust, and then see which ones are in there?**

In the Anthropic Rust SDK (anthropic-sdk-rust), both jobs belong to `client.organization().workspaces().service_accounts()`. Call `add` with a `ServiceAccountAddParams` value to send `POST /v1/organizations/workspaces/{workspace_id}/service_accounts`. Awaiting it returns a `ServiceAccountWorkspaceMember`. To see the service accounts in the workspace, call `list` with `ServiceAccountListParams`. It sends `GET` to that same path and returns `Page<ServiceAccountWorkspaceMember>`.

```rust
// add_params: ServiceAccountAddParams
// returns ServiceAccountWorkspaceMember
client.organization().workspaces().service_accounts().add(add_params).await

// list_params: ServiceAccountListParams
// returns Page<ServiceAccountWorkspaceMember>
client.organization().workspaces().service_accounts().list(list_params).await
```

On this workspace resource the method is named `add`, and there is no `create`.